Bringing a five-hour session limit or the weekly usage limits back to full is possible for a Claude Max subscriber who holds what Anthropic calls a limit reset. For example, a person who has used up the weekly allowance can apply one to refill it. Without a limit reset, the weekly allowance returns at the account's assigned time, shown in Settings > Usage.